While trimming an agent's instructions, Hannah finds a line telling it not to trigger charts from within its scripts. It looks fussy, and she is tempted to delete it.

She should keep it for now. In the copilot-kit-ag-ui quickstart from the anthropics/claude-quickstarts repository, the system prompt of the `financial-assistant` Claude Managed Agent tells it to call visual tools directly, never from inside repl scripts. The reason lies in `@ag-ui/claude-managed-agents`, the adapter between Managed Agents and AG-UI. A custom tool call wrapped in a repl script parks the session on the repl call itself. Version 0.0.1 of the adapter reads that state as unanswerable and interrupts.

The quickstart's design notes say to drop the prompt line once the adapter handles repl suspension. The prompt is the prose of `agents/financial-assistant.md`.